**Claude Enterprise, Claude Platform on AWS, and Claude Models on Google Cloud: separate CMEK setup**

Claude Enterprise, Claude Platform on AWS, and Claude Models on Google Cloud (Anthropic managed) are the three products whose customers set up a customer-managed encryption key (CMEK) by choosing the setup page for their product and following its steps. The Admin API procedure of creating an external key, validating it, and attaching it to a workspace is meant for Claude Platform.